Fix the role, repeat the request, or refresh the version ID: these are three responses to errors while retrieving Anthropic's zero data retention (ZDR) eligibility list on the Claude API (beta `platform-efs-attestation-2026-11-05`). A credential without the developer role or higher is behind a 403, whether you were listing versions or downloading a file. Another attempt is the answer to a 503 on either request. Looking up the newest version once more and using its ID is what to do when the download returns 404.